**Q: I've added the Anthropic SDK for Java to my project, but how does it know my API key? Do I have to put the key in my source code when I make the client?**

The key can stay out of your code. Set the environment variable `ANTHROPIC_API_KEY`, then create the client with `fromEnv()`:

```java
import com.anthropic.client.AnthropicClient;
import com.anthropic.client.okhttp.AnthropicOkHttpClient;

AnthropicClient client = AnthropicOkHttpClient.fromEnv();
```

The call takes no arguments, because it configures the client using `ANTHROPIC_API_KEY` from the environment. You call the method on `AnthropicOkHttpClient` and store the result in a variable of type `AnthropicClient`. That `client` object is what your Java application then uses to send requests to the Claude API.